**Briefing: measurement and budget control in the Adspirer agent**

*Subject:* the Adspirer Ads & Performance Marketing Agent, a Claude marketplace plugin. All capabilities below are as claimed in its listing.

**What it reports.** Results from different channels appear side by side. The metrics named are blended ROAS (return on ad spend), CPA (cost per acquisition), CPC (cost per click), CTR (click-through rate), conversion rate, impression share, ACoS (advertising cost of sales) and TACoS (total advertising cost of sales). Three Google products are read alongside the ad platforms: Google Analytics (GA4), Search Console and Tag Manager.

**How it checks tracking.** A conversion is an action that an advertiser wants, such as a purchase. Adspirer offers conversion-funnel diagnosis and conversion-tracking audits, and these span GA4, Tag Manager and the Meta Pixel.

**Where it looks for waste.** Wasted-spend audits surface four kinds of item that are spending without converting: keywords, ad sets, ASINs (Amazon's product identifiers) and placements. The same audits flag sudden shifts in cost or in conversion rate.

**What it does with campaigns.** Optimization is a further part of the offer. On the search side, the agent researches keywords, handles match types and harvests converting search terms. On the budget side, it prunes the negative keywords, ASINs and placements that are draining budget, manages bids and budget pacing, and moves money toward what converts.